**Is there something in the Claude marketplace for certification work in industry? A colleague mentioned a name starting with "Iso" but I didn't catch it.**

Your colleague most likely meant Isometric. It has a plugin listing in the Claude marketplace at claude.com/marketplace/plugins/isometric, where it appears under the tagline "Agentic certification for the industrial economy." The listing carries an "Add to Claude" button, so that page is where you add the plugin to Claude. On the same page, Isometric describes itself as the agentic certification platform for the industrial economy and names the tools that the plugin provides.